**Can I call a single tool on the Contract Reasoning server from my shell? My JSON contains contract text full of quotation marks, and escaping it is painful.**

Yes. The server's entry point in the Claude for Healthcare plugin, `servers/documents/src/index.mjs`, speaks MCP over stdio when invoked bare, with no arguments. Given a tool name and a JSON argument, it instead runs one tool call as a CLI:

```
src/index.mjs <tool> '<json>'
```

For document text, pass `-` in place of the JSON. The server then reads the JSON from stdin, and a heredoc supplies it with no shell escaping:

```
src/index.mjs <tool> - <<'EOF'
<json>
EOF
```

Replace `<tool>` with the tool's name and `<json>` with its arguments.